**Updated the URL to `/v1/tunnels`. Migration done?**

*I did a find-and-replace on `/v1/organizations/tunnels` across our MCP tunnel scripts. Anything I missed?*

The path is one of three changes needed to leave the deprecated Admin API surface for MCP tunnels on Claude Platform (research preview). The beta header and the scope of your Workload Identity Federation (WIF) token change as well:

| Item | Old | New |
| --- | --- | --- |
| Path | `/v1/organizations/tunnels` | `/v1/tunnels` |
| `anthropic-beta` | `mcp-tunnels-2026-05-19` | `mcp-tunnels-2026-06-22` |
| WIF token scope | `org:manage_tunnels` | `workspace:manage_tunnels` |

Scripts you haven't converted yet can keep calling the old surface, which continues to work during a migration window.